**`--auth-token-stdin` and `--api-key-stdin`: which reads what**

`--auth-token-stdin` reads a bearer token from standard input, and `--api-key-stdin` reads an API key from the same place. Both are global flags of `ant`, the command-line tool for the Claude API. Each one takes everything on standard input, which leaves no room there for a JSON or YAML request body, so the body's fields must be passed as flags.

```bash
printf '%s' "$TOKEN" | ant beta:agents create \
  --auth-token-stdin \
  --name "My Agent" \
  --model '{id: claude-opus-5-6}'
```

The `beta:` prefix marks agents as a beta resource.